**Measuring whether Claude's legal summaries cover the content: ROUGE**

*Which metric shows if my contract summaries are leaving things out?*

Look at ROUGE scores. ROUGE measures the overlap between a generated summary and a reference summary created by an expert. It focuses primarily on recall, meaning how much of the reference turns up in the generated text, and that makes it useful for evaluating content coverage.

To apply it to a legal summarization pipeline built on the Claude API, have a legal expert write a reference summary for each test contract, generate Claude's summary of the same contract, and score the overlap between the two. ROUGE is one candidate metric within a broader empirical evaluation, which should combine quantitative measures like this one with qualitative methods.